Ingrid's consultancy sets up a separate area in its Anthropic organization for each client engagement and retires it when the contract ends. She wants her Rust provisioning service to do both steps.

Workspaces in the Anthropic Rust SDK are managed with `client.organization().workspaces()`, which has five methods:

- `create(WorkspaceCreateParams)` sends `POST /v1/organizations/workspaces`.
- `retrieve(WorkspaceRetrieveParams)` sends `GET /v1/organizations/workspaces/{workspace_id}`.
- `update(WorkspaceUpdateParams)` sends `POST /v1/organizations/workspaces/{workspace_id}`.
- `list(WorkspaceListParams)` sends `GET /v1/organizations/workspaces`.
- `archive(WorkspaceArchiveParams)` sends `POST /v1/organizations/workspaces/{workspace_id}/archive`.

Her service calls `create` at kickoff and `archive` at the end of the contract. Both return a `Workspace` when awaited, as do `retrieve` and `update`. Only `list` differs, returning `Page<Workspace>`.